**Linked accounts** in Anthropic's Verification Portal (portal.anthropic.com) is where a platform links Google Cloud projects for Enterprise Frontier Safeguards (EFS, beta) on Claude models on Google Cloud (Google managed). A platform serves Claude to its own end customers. For each project:

1. Open **Linked accounts** and click **Link account**.
2. Select **Google Cloud** and enter the project ID.
3. Run the gcloud commands that the portal shows, then click **I've granted access**.
4. Select **Customer use** and click **Verify**.

Buckets and the encryption key can live in the project that calls Claude or elsewhere. Link every project you'll use.